**Which stages does the recruiting skill in Anthropic's HR plugin move candidates through, and in what order?**

Six stages are defined in the `recruiting-pipeline` skill, which belongs to the human-resources plugin in Anthropic's anthropics/knowledge-work-plugins repository. In order, they are Sourced, Screen, Interview, Debrief, Offer and Accepted. A candidate starts at Sourced once identified and contacted, passes a phone or video Screen, and goes on to the Interview stage. The team decides at Debrief, the offer is extended at Offer, and the pipeline ends at Accepted. For each of the six, the skill gives Claude a short description and the key actions to take.